A family-history app untangles conflicting census records with Claude's help. Its developer edited one line, replacing the older model name with Claude Opus 5.6, and now each call to the Claude API comes back as a 400 error. She suspects a bad key or an outage.

The cause is in the request body. It still carries `thinking={"type": "enabled", "budget_tokens": 10000}`, the Python form of extended thinking, where Claude reasons within a fixed token budget. Claude Opus 5.6 rejects the `"enabled"` type, as does every Claude 4.7 or later model, so the 400 is the expected result. These requests must use adaptive thinking, in which Claude thinks when the request calls for it. Drop the budget and send these arguments instead:

```python
thinking={"type": "adaptive"},
output_config={"effort": "high"},
```

The `"high"` value is an example; choose the effort level from your own evaluations.